Kwame runs volunteer scheduling for a food bank. His information sits in several Notion tables, plus notes from weekly coordination meetings, and he wants to know whether Claude could query across them, set up a new table for a holiday drive, and arrange how it is displayed.

The tool list for the Notion connector in the Claude marketplace covers that ground. For databases, data sources and views it names notion-create-database, notion-query-data-sources, notion-query-multiple-data-sources, notion-update-data-source, notion-create-view and notion-update-view. It also includes notion-query-meeting-notes. By their names, notion-create-database matches the new holiday table, notion-query-multiple-data-sources matches a question spanning several tables, the two view tools match the display, and the meeting-notes tool matches his weekly notes. Kwame can add the connector from its marketplace page with "Add to Claude".